A stop reason of `budget_reached` tells a developer that a Claude Managed Agents (beta) session hit the spending cap set in its `budget`. At that point the session pauses and goes idle. Because the platform checks the cap between model requests, the request that pushes the running list cost over the line is allowed to finish. As a result, the final list cost (consumption priced at public list rates) may end up a fraction above `max_list_cost`.